**Blocking disallowed page requests with Playwright in Python**

To stop a page that Claude opened from loading resources from hosts you refuse, test each request's URL before it goes out. With Playwright and the browser toolset (beta) in Anthropic's Python SDK, add a method to your driver class that reads `route.request.url`, passes it to your own `is_allowed(url) -> bool` function (the one your URL policy calls), and then aborts or continues. The mechanism that attaches the method to the browser context is `context.route`, using the pattern `"**/*"`.

```python
class MyBrowser(BetaAbstractBrowserToolset20260801):
    ...

    def _guard(self, route):
        if not is_allowed(route.request.url):
            return route.abort("blockedbyclient")
        route.continue_()

    # On the Playwright browser context, inside the driver:
    # context.route("**/*", self._guard)
```